`mid-conversation-tool-changes-2026-07-01` is the single Claude API beta behind both tool-change blocks: `tool_addition`, which announces a tool that has become available, and `tool_removal`, which announces one that has been withdrawn. Either block goes inside a `role: "system"` message appended to the conversation. The beta belongs to the blocks and not to the message type. On Claude Fable 5.2, a plain mid-conversation system message is accepted without any beta; one is required only when the message carries a tool-change block or uses `clear_at`, the field that scopes a reminder to one turn.